**I figured any custom tool call can go async, whoever triggers it. Does that hold when Claude's own code calls my tool?**

It doesn't. With programmatic tool calling in the Claude Messages API, look at the `caller` field on the `tool_use` block. When it names code execution, Claude's code made the call, and such a call can't be async. Answer it with a final result, even if the work is slow, instead of a running result. The restriction covers only that call: a late result for a different async call can go in the same `user` message. While the run of Claude's code is unfinished, that message can contain only `tool_result` blocks, so hold back any text from the user.